Once a service account is archived, its role in a workspace can no longer be changed through the Claude API's role update call, and a request that tries is rejected. An archived workspace is a separate case, which returns HTTP 400. The call that enforces the restriction on archived service accounts is the beta organization endpoint Update Service Account Workspace Member, which otherwise sets a new `workspace_role` on an explicit membership.